**The `agents` project in Claude Quickstarts**

The `agents` project is part of Claude Quickstarts, the GitHub repository anthropics/claude-quickstarts, which collects projects for developers starting to build applications with the Claude API. It is a minimal educational implementation of LLM (large language model) agents that uses the Claude API. A note near the top of its README sets expectations directly: "This is NOT an SDK, but a reference implementation of key concepts". The code exists to show those concepts in working form.